**`roles/cloudkms.cryptoKeyEncrypterDecrypter` and its companion role**

`roles/cloudkms.cryptoKeyEncrypterDecrypter` is one of two roles that Anthropic's service account gets on a Google Cloud KMS key for Claude's customer-managed encryption keys (CMEK). The other is `roles/cloudkms.viewer`. With gcloud, each role needs its own run of the binding command, so repeat this with `--role=roles/cloudkms.viewer`:

```bash
gcloud kms keys add-iam-policy-binding <your-key-name> \
  --project=<your-project-id> \
  --location=<region> \
  --keyring=<your-keyring-name> \
  --member="serviceAccount:anthropic-cmek-client-us@gcp-anthropic-cmek-clients.iam.gserviceaccount.com" \
  --role=roles/cloudkms.cryptoKeyEncrypterDecrypter
```

Console users confirm that **Resource** in the Grant access dialog shows the key.